Ines runs support tooling for a furniture retailer. Her agent built on the Claude API has been saving notes for weeks, and she tracks what it saved in a spreadsheet that she updates by hand. She wants the API to tell her what is actually stored.

The List Memories endpoint of the Claude API, currently in beta, answers that question. A memory store holds memories, which are text documents kept at paths. The endpoint is `GET /v1/memory_stores/{memory_store_id}/memories`, and each call covers one store. Ines puts that store's ID, which has the form `memstore_...`, into the `memory_store_id` path parameter:

```bash
curl https://api.anthropic.com/v1/memory_stores/memstore_01Wf3kQ8tZxB2mVr7HcJ4aNd/memories \
    -H 'anthropic-version: 2026-10-21' \
    -H 'anthropic-beta: agent-memory-2026-07-22' \
    -H "Authorization: Bearer $ANTHROPIC_API_KEY"
```

If she had a second store, she would make a second request with its ID.